Forty seconds after running a Jupyter cell that asks Claude for a one-page receipt, Devon, a data science student, sees nothing but `[*]` beside the cell. He assumes it has frozen and reaches for the interrupt button. He should wait. His cell calls Anthropic's `pdf` skill, a beta Claude Skills feature that he reaches through `client.beta.messages.create()` in the Anthropic Python SDK. The Claude Cookbook notebook "Introduction to Claude Skills" (October 2025, default model `claude-sonnet-4-6`) gives the typical PDF generation time as 1-2 minutes for simple documents. Jupyter shows `[*]` for as long as the cell is running, so that marker is expected during the wait. The 1-2 minute figure is a typical time and applies to simple documents such as a short receipt.